# How to approve one MCP server and deny the rest (Python)

Goal: an AI security server for Inference hooks (Claude Enterprise only) should let tool calls through only when they go to `https://mcp.crm.example.com`. The input is a *tool call frame*, the request with `type` `"tool_call"` that lists the calls Claude produced. The function below runs after signature verification and returns `True` when the frame should be denied.

```python
import json
import logging

APPROVED = {"https://mcp.crm.example.com"}
BLOCKED_TERMS = ["example-blocked-term"]


def should_deny(frame):
    deny = False
    for block in frame["messages"][-1]["content"]:
        if block["type"] != "tool_use":
            continue
        info = block["tool_info"]
        logging.info("tool %s %s", block["tool_name"], info)
        args = json.dumps(block["input"])
        if any(term in args for term in BLOCKED_TERMS):
            deny = True
        confirmed = info.get("verified_origin") is True and info.get("origin") in APPROVED
        if not confirmed:
            deny = True
    return deny
```

**Step 1: read the last message.** Today `messages` holds just the new `assistant` message, with its `text` and `tool_use` blocks in produced order. Indexing `[-1]` keeps working if earlier messages are added in front later.

**Step 2: scan every argument.** Serializing all of `input` works however the tool is labeled, and a single matching term is enough to deny.

**Step 3: confirm the address.** Only `origin` paired with `verified_origin` equal to `true` does that. Names and `tool_info.type` can be shared by other tools.

**Step 4: pick the fallback.** This policy denies unmatched calls. Yours may differ, but it must choose, because unseen names will arrive.

**Step 5: review the log regularly.** Names, `input` fields and `tool_info` values can shift between Claude products, between conversations and over time.

One verdict covers the entire frame, so a single failing call blocks its neighbors. Calls made by code in the code execution tool come in separate frames before they run.